`event_deltas=["agent.message"]` is the Python SDK argument that requests live text previews on a Claude Managed Agents session stream. It goes to the beta sessions client next to the session's ID:

```python
stream = client.beta.sessions.events.stream(
    session_id=session.id,
    event_deltas=["agent.message"],
)
```

With it, this connection receives assistant text incrementally while the model is generating, ahead of the buffered `agent.message` event. The setting belongs to the connection being opened and does not turn previews on for the session as a whole.